Known technical quirks belong at the start of a build, in the prompt given to Claude. They may come from earlier Claude sessions or from your own debugging. The anatomy explorer built on the npm package `@ebi-gene-expression-group/anatomogram` shows why: its SVGs render invisible by default, and their UBERON IDs (the ontology identifiers used to target elements) get stripped during optimization. Left unwarned, Claude writes working code that produces a blank screen and then spends iterations diagnosing the cause.